# Version reference: Claude Code artifact connectors and comments

Artifacts are live pages that Claude Code publishes to claude.ai. Several of their capabilities depend on the Claude Code version.

**v2.1.209: connector calls.** From this version, an artifact can call MCP connectors whenever someone views it, so viewers get current data in place of a snapshot from the building session. The capability is on Pro, Max, Ultra, Team, and Enterprise plans. Older versions publish the page with whatever the session gathered while building it.

**v2.1.221: reading comments.** Claude can read comments when you supply the artifact's URL and ask:

```text
Read the comments on https://claude.ai/code/artifact/5fbea6f3-... and make the changes the commenters ask for.
```

**v2.1.228: comment watches.** After a session publishes an artifact, Claude Code watches it. A comment you send to Claude reaches the session right away, and Claude can read the thread and reply unasked, as far as the session's permission mode allows.

**v2.1.326: feature flags.** On any version before this one, reading or watching comments requires feature-flag fetching to be on.

## Checking on a watch

Run `/tasks` to see which artifacts the session is watching. Select the **System tasks** row and press `Enter` to list the watches Claude Code started on its own. Those watches can end after several hours of inactivity. The message `Stopped watching Artifact: <name>` with `(idle)`, `(connection lost)`, or `(made room for a newer watch)` means the watch is over, and asking Claude to republish the artifact starts it again.